**The Gainsight (Customer Communities) plugin has three search tools, right? What are they called?**

Right, there are three. The Claude marketplace listing for Gainsight (Customer Communities) shows search_analytics, search_discussions and search_unified. They form the smallest group among the 13 tools of the Gainsight Community MCP, the connector between a Gainsight Customer Community and Claude; the rest are four admin_ tools and six analytics_ tools. One naming detail can cause confusion: search_analytics has "analytics" in its name, but its prefix is search_, so it counts among the three search tools and is separate from the six analytics_ tools.